Inviting people, assigning roles, organizing workspaces and their members, and managing API keys can all be scripted for an Anthropic organization. So can reading rate limit, usage and cost reports, and managing service accounts, workload identity federation (WIF) or customer-managed encryption keys (CMEK). These tasks go to the Admin API, whose paths sit under `https://api.anthropic.com/v1/organizations/*`. Two jobs fall outside it: sending messages, and handling end customers' user profiles, which have an API of their own.